**A 30-second limit and a 100-millisecond pause while Zoom authenticates**

Thirty seconds is the default time that the Windows SDK example in the Zoom plugin (Anthropic's `knowledge-work-plugins` repository) allows for authentication to finish, and 100 milliseconds is its pause per loop iteration, added so that the CPU does not spin. Between pauses the loop pumps Windows messages and compares the elapsed seconds with the limit, continuing until the authenticated flag is set. Both numbers belong to the function `WaitForAuthentication`, whose timeout check reads:

```cpp
if (elapsed >= timeoutSeconds) {
    std::cerr << "ERROR: Authentication timeout after " << timeoutSeconds << " seconds" << std::endl;
    return false;
}
```